To learn what a move to Claude Opus 5.6 would break before any file changes, a developer can ask Claude for a list and tell it not to edit. Claude can also be asked to carry out the migration of the project. Both requests go through the `/claude-api` command, shown here with the check first and the migration second:

```text
/claude-api list what breaks moving to claude-opus-5-6. Don't edit code.
```

```text
/claude-api migrate this project to claude-opus-5-6
```